**Retiring shared review rules in the right order**

Diego, a DevOps lead at a media company, plans to end the company-wide review rules on Friday and wants a checklist so that nothing is left half-configured.

Turning off the Claude Approvals organization policy, or changing its config repository, has work on both sides of the switch:

1. In the repositories' policy files, remove each `"@name"` (shared local) and `org/<name>` (shared classifier) reference to the current config repository, unless the new one defines the same name.
2. In each repository that will be left with no rules, check how GitHub treats stale approvals and stop requiring the **Claude Approvals** check.
3. With an Owner role or the Claude Ship Admin permission, click **Edit** under **Organization settings > Claude Ship** and turn off **Organization policy**, or have an Owner pick another **Config repository**.
4. In each repository left with no rules, dismiss Claude's approving reviews on open pull requests.